**Network access for a Claude for Government fleet deployment**

Network access is one of the steps in deploying Claude Desktop to a fleet for Claude for Government. It covers two kinds of client: the Claude Desktop app and users' browsers. Both must be allowed to reach the hosts that the Claude for Government documentation lists. Browsers are part of normal use, since users finish their organization sign-in in a browser.